An IT coordinator at a school logs requests for broken projectors and forgotten passwords as support tickets. Before adding anything to Claude, she wants to know whether one plugin covers a ticket from opening to removal. The Zoho Desk plugin in the Claude marketplace provides five MCP tools for creating, reading, updating and deleting support tickets. A new ticket is made with `createTicket`, and an existing one is changed with `updateTicket`. Reading is split across two tools whose names differ by one letter, the plural `getTickets` and the singular `getTicket`. Removal is handled by `deleteTicket`. For her projector case, the matching tools in order would be `createTicket` to log it, `getTicket` to read it back and `updateTicket` to change it.